**Q: Everything in the translation queue is done. What does the code-migration skill in Anthropic's Claude Code Migration Kit do next?**

Three steps follow an empty translation queue:

- **Step 4 (compile)** runs through `prompts/05-survey-build.md`: a survey build, then a machine queue, then fixers that work without compiler access. The skill skips this step entirely if it already dissolved into Step 3, which happens when the target language's typecheck is cheap.
- **Step 5 (run it)** covers hello world and smoke checks.
- **Step 6 (match behavior)** is either a burndown of the inherited test suite or a parity referee against the old code.